Asking the Claude API for an experimental feature can go wrong in two ways that end in one outcome. A developer may send a name that isn't a valid beta, or may request a beta that is closed to their organization. Betas are requested by name in the `anthropic-beta` header, and in both situations the API refuses the call instead of running it. What comes back is an HTTP `400` error response whose `error` object carries the type `invalid_request_error`.